Bea has written a Claude Code mod that draws an illustrated background behind the conversation. She tried it in her terminal and saw nothing, then opened the Desktop app and got an empty area where her vector drawing should be.

Backdrops, set with `$.theme.set` in Claude Code v2.1.319 or later, aren't drawn in the terminal. To try a backdrop mod, she saves it under `~/.claude/skills/` and starts a new local session in the Desktop app's Code tab.

The blank area is a separate matter. Her hook at the `Backdrop` render site draws with an `Svg` element, and backdrops have their own limits for `Svg` markup. When such a backdrop comes up blank in the Desktop app, the next step is to compare the markup with the backdrop `Svg` limits.